**Q: My manager wants activity data on connectors, plugins, skills and artifacts across our organization. Is that one call in the Python SDK or several?**

It takes four calls in the Anthropic Python SDK, one per resource, all under the beta `client.beta.organization.analytics` namespace and all written as `list(**params)`:

| Method | GET path | Item type |
|---|---|---|
| `connectors.list` | /v1/organizations/analytics/connectors | `BetaAnalyticsConnectorActivity` |
| `plugins.list` | /v1/organizations/analytics/plugins | `BetaAnalyticsPluginActivity` |
| `skills.list` | /v1/organizations/analytics/skills | `BetaAnalyticsSkillActivity` |
| `artifacts.list` | /v1/organizations/analytics/artifacts | `BetaAnalyticsArtifactActivity` |

Each one wraps its items in a `SyncPageCursor`. The full form of the first, for instance, is `client.beta.organization.analytics.connectors.list(**params)`, which returns `SyncPageCursor[BetaAnalyticsConnectorActivity]`.